**Capping tokens, managing MCP servers, and showing a banner in Claude Desktop 3P**

To cap each user's tokens over a window, or to delete idle sessions automatically, an Enterprise Admin Console administrator opens **Limits**. Control over desktop extensions, built-in connectors, managed MCP servers, and the MCP servers users add themselves is on **Connectors**. A banner, deprecation warnings, feature announcements, and end-user attribution are all set on **Appearance**.